**Worked example: reading an advisor consultation on the event stream**

A developer runs a Claude Managed Agents session (beta, header `managed-agents-2026-04-01`) on the Claude API. The agent uses `claude-sonnet-5` and has `claude-opus-5-6` as its advisor, the model that the primary thread can consult mid-turn. While the agent plans a database schema, these events typically appear in this order:

1. `session.thread_created`
2. `session.thread_status_running`
3. `agent.thread_message_received`
4. `session.thread_status_idle`, with `stop_reason: end_turn`
5. `session.thread_status_terminated`

**Whose events are they?** The platform spawned a thread named `anthropic.advisor` for this one consultation, and the thread terminates itself on completion. The lifecycle events carry that name in `agent_name`. Event 3 is the advice, delivered to the primary thread, and it carries the name in `from_agent_name`.

**What is absent?** The consultation produces no `agent.tool_use` event, and the session's stream shows no `agent.thread_message_sent`. The platform composes the consultation input, so the agent has nothing to send. Listing the advisor thread's own events does reveal an `agent.thread_message_sent`, which holds the advice.

**What does the advice contain?** Here the developer sees only:

```json
[{"type": "redacted"}]
```

`claude-opus-5-6` returns redacted results, so every client surface gets the placeholder while the agent reads the complete advice server-side. An advisor with plaintext results, such as Claude Opus 4.8, would deliver readable text. The split mirrors the result variants of the Messages API advisor tool, and some agent models pair only with redacted-result advisors.

**Is the order fixed?** It isn't. In another consultation, events 4 and 5 could arrive before event 3, because the advice has no guarantee of coming first. Seeing the thread go idle or terminate doesn't show that delivery has happened.